**Zooming into one of several images with Claude**

A question can come with more than one image, and then a zoom request has to say which one it means. The Claude Cookbook zoom-tool notebook, written in Python, numbers the images from zero, so the first is 0 and the second is 1. A number with no matching image produces a text block as the tool's result; with two images loaded, a request for 2 returns `Error: image_index 2 is out of range`. The message follows the template `Error: image_index {image_index} is out of range`, and the `zoom` argument that carries the number is `image_index`.